A Model Context Protocol (MCP) server can offer the client's language model a tool for one generation request without that tool matching any registered tool. The definition is scoped to the request in which it appears. The place for such definitions is the `tools` array of a sampling request, usable when the client has declared the `sampling.tools` capability. MCP Sampling, which lets servers request completions through clients, was deprecated in protocol version `2026-07-28`.